A computer science student is adding Zoom meetings to an iPhone app for her final project. She follows the documentation link that came with Zoom's download and lands on general pages instead of the iOS ones.

This mismatch is a known one. The Zoom plugin, a partner-built Claude plugin in Anthropic's knowledge-work-plugins repository, lists it among the contradiction and drift notes in the iOS versioning and compatibility reference of its Meeting SDK skill. According to that reference, the `README.md` in the Zoom iOS Meeting SDK package points to the generic Meeting SDK docs root, while the iOS platform docs live at `/meeting-sdk/ios/`. The package version that the reference observed was `v6.7.5.33005`.

The student should go to `/meeting-sdk/ios/` for iOS documentation instead of stopping at the root page that the package's `README.md` links to.